Someone holding a relative's handwritten recipe, and wanting a digital version to cook from and pass around, can hand the job to Claude. The user uploads the recipe as an image. Claude pulls out the text, supplies useful notes on ingredients or techniques, and builds a shareable digital recipe card. What makes this possible is vision, Claude's ability to understand image content. The same capability covers photos, screenshots and diagrams as well as handwritten notes.